# Questions and answers about Claude for Government Config settings

These answers concern the **Config** page in the Claude for Government admin portal, where tenant administrators and organization owners set product behavior.

**Do an organization's instructions stack on top of the tenant's?**
No. **Organization instructions** are the instructions Claude follows for everyone in an organization, and a value set at the organization level takes the place of the tenant's value for that organization.

**When does edited instruction text start to apply?**
It applies from the next message each member sends.

**Can an administrator reword the notification members see at sign-in?**
No. The system-use notification is fixed text. The **Claude Desktop banner** setting under Appearance is a different thing: a persistent banner across the top of Claude Desktop, which is Off by default.

**The import banner is switched on, so why do members not see it?**
**Show the Claude for Government Web import banner** has two conditions. Anthropic must have enabled the import for the organization, and the member needs Claude Desktop 2.9939.2 or later, since earlier versions ignore the setting. When both hold, Claude Desktop's home screen invites members to import their conversations and projects from Claude for Government Web. The default is Off.

**Does Block all workspace folders leave Claude unable to work with folders?**
Not entirely. That checkbox in **Allowed workspace folders** means members can pick no project folder in Claude Desktop. In Chat and Cowork, Claude can still work in folders it creates within its own sandbox.